The clinical trial protocol skill in Anthropic's `anthropics/life-sciences` repository sets citation conventions for several categories of its Section 11 reference list. Similar clinical trials carry their ClinicalTrials.gov identifier, following this template:

```
[Authors]. [Title]. [Journal]. [Year];[Vol]:[Pages]. ClinicalTrials.gov Identifier: NCT[number].
```

Background literature is cited in AMA or Vancouver style. Intervention documentation, meaning the manufacturer's Investigator's Brochure, IFU (Instructions for Use) or device technical specifications, is marked TBD if needed.